**`skills/get` as a recovery step (MCP Skills extension)**

`skills/get` retrieves a skill entry by URI, and a host also uses it to refresh an entry whose metadata has gone stale. Under the MCP Skills extension (`io.modelcontextprotocol/skills`), hosts MUST NOT use skill content that fails verification, so the refresh is the way back to a usable skill. This request uses protocol revision `2026-07-28` or later and omits `_meta` for brevity:

```json
{
  "jsonrpc": "2.0",
  "id": 2,
  "method": "skills/get",
  "params": {
    "uri": "skill://code-review/SKILL.md"
  }
}
```